**Q: What counts as a duplicate when the month-end-prep skill scans my books?**

The month-end-prep skill, part of Anthropic's Small Business plugin in the GitHub repository anthropics/knowledge-work-plugins, handles this in Step 4, "Detect suspicious duplicates." It tells Claude to flag a charge or deposit only when all three conditions hold: the amounts are the same within 0.01 in the business's currency, the vendor or customer name is the same, and the two were posted within 5 calendar days of each other. Two out of three is not enough.

Flagged pairs are presented to you, and you decide what each one is. A pair may be legitimate, such as a recurring weekly subscription, or it may be a real duplicate to void.